**Q: I already read Anthropic's Consumer Terms of Service and Privacy Policy back when I had a personal Claude account. Those cover my Claude for Education account too, correct?**

Not where Anthropic acts as the data processor. In that role, the Anthropic Consumer Terms of Service and the Privacy Policy do not apply to use of the Claude for Education plan. The distinction depends on which role Anthropic holds. Anthropic's Privacy Policy describes how Anthropic collects, uses and shares personal information when it is acting as a data controller in providing the Claude services to your university. What governs your use of the Claude for Education plan account is the agreement between Anthropic and your university, and your Claude for Education administrator is the contact for its details.